Contesting a DMCA removal with Anthropic's ip-legal plugin starts with four confirmations rather than with drafting. The takedown must have been a response to a §512 notice, the user must believe in good faith that there was a mistake or misidentification, the user must be ready to make the federal-jurisdiction admission, and an attorney must be in the loop. The §512(g)(3) counter-notice is drafted next, and output is written only after a loud gate on the jurisdiction admission and the perjury statement. The command in anthropics/claude-for-legal is `/ip-legal:takedown --counter`.